Keeping all the work in one agent's hands, while letting it ask Claude Opus 5.6 for guidance during a turn, requires opting out of two defaults in Claude Managed Agents (beta). Left unset, subagents and workflows stay on, so the agent could still delegate. For an agent on `claude-sonnet-5-6`, the Python SDK call marks both as `disabled` and enables the `advisor` member of a `multiagent_20261001` block:

```python
agent = client.beta.agents.create(
    name="Test fixer",
    model="claude-sonnet-5-6",
    system="You repair failing tests.",
    multiagent={
        "type": "multiagent_20261001",
        "advisor": {"type": "enabled", "model": "claude-opus-5-6"},
        "subagents": {"type": "disabled"},
        "workflows": {"type": "disabled"},
    },
)
```